**Q: How long does the Marketing plugin's `/seo-audit` want my page titles and those short search-result descriptions to be? And which pages does it check?**

In its on-page SEO audit, the `/seo-audit` skill (Marketing plugin, anthropics/knowledge-work-plugins) evaluates key pages: the homepage, top landing pages and recent blog posts.

Title tags should be within 50-60 characters. The skill also checks that they are present, unique and include the target keyword. The short descriptions are called meta descriptions, and they should be within 150-160 characters. The skill checks that those are present, compelling and include a call to action.